**Worked example: indexing a due diligence data room by summary (Python)**

An acquirer's counsel receives several hundred long agreements and needs to ask which ones contain a change-of-control clause. Searching a collection with a large language model usually means retrieval-augmented generation (RAG). Basic RAG might be insufficient when documents are large or when precise retrieval is crucial, and this data room meets both conditions. Summary indexed documents, an advanced RAG approach, fits the case.

**Stage 1: summarize every document.** Claude writes one concise summary per agreement. In this sketch, `client` is an existing Claude API client from the Python SDK, and `corpus` maps file names to extracted text.

```python
def short_summary(text):
    response = client.messages.create(
        model="claude-opus-5-6",
        max_tokens=16000,
        system="You are a legal analyst who writes concise summaries.",
        messages=[
            {"role": "user", "content": f"Summarize this agreement concisely:\n{text}"},
        ],
    )
    return next(block.text for block in response.content if block.type == "text")


index = {name: short_summary(text) for name, text in corpus.items()}
```

**Stage 2: rank against the question.** When counsel asks about change of control, the application gives Claude the question and the summaries in `index`, and asks it to rank how relevant each summary is to that question. The ranking determines which agreements are retrieved.

**What this gains.** Compared with traditional RAG methods, the approach ranks documents for retrieval more efficiently and uses less context. Those properties suit exploration of a large collection such as a data room.

**Reference implementation.** The sketch omits the ranking code. The summarization recipe in the Claude Cookbook (https://platform.claude.com/cookbook/capabilities-summarization-guide) has a section on summary indexed documents with a code-based example, and it also shows a complete implementation of contract summarization with Claude.